# Why Alignment Mattered to ASAPP's GenerativeAgent

GenerativeAgent is an automated customer service product from ASAPP, a company with more than ten years of work applying AI to contact centers. ASAPP powers GenerativeAgent and its other AI-driven service solutions with Claude, as Anthropic's case study on the company describes.

A defining feature of GenerativeAgent is that the companies using it can instruct it on how to help solve their customers' problems. Those instructions are useful only if the underlying model follows them. For this reason the case study called Claude's alignment capabilities a crucial differentiator in ASAPP's choice. In this setting, alignment showed up as staying within defined parameters: the case study said that other AI models might ignore instructions or make problematic assumptions, while Claude adhered to the parameters it was given. Gabe Maggiotti, Director of Machine Learning Engineering at ASAPP, put it briefly: "We have experienced that Anthropic has better alignment." These are ASAPP's and the case study's accounts, and no Claude model version is named for them.

According to the case study, Claude made ASAPP's task easier in two ways. It followed instructions from business users, and it engaged customers naturally with clarifying questions when GenerativeAgent needed more information.

End customers responded to this style. Nirmal Mukhi, ASAPP's VP of AI Engineering, observed that people "expect a very rigid, menu-driven system" when they deal with automation. With GenerativeAgent, the case study reported, customers moved from terse, command-like input to full, natural conversation within just a few exchanges. The platform also keeps context across a conversation, so customers do not have to say the same thing twice.